A Claude skill is a set of written instructions that Claude opens when a job matches it, and it can be tied to a trigger phrase. Once you and Claude have agreed on the rules, ask in the same chat: "Make a skill so that when I say 'edit for clarity' it follows those rules." If Claude can't save skills for you, ask it for a step-by-step guide.